An account executive asks for warm accounts and is surprised that a colleague's big customer is missing from the results. If that customer sits outside his own segments, the Common Room plugin's prospect skill explains the gap. It tells Claude to begin by fetching the `Me` object, which gives the user's segments. When prospecting against `Organization` records, the companies already in Common Room, Claude defaults to filtering within "My Segments".

To see accounts outside his own segments, the executive asks for a broader search, which is the stated exception to that default. Because the object types differ in what they can filter on, the skill also has Claude check `commonroom_get_catalog` for the filters each object type has.